**We want to freeze new Claude API keys company-wide during a credential cleanup. Does that mean changing everyone's role?**

No role changes are needed. An organization admin can turn off key creation on the Security page of the Claude Console (`platform.claude.com/settings/security`), which has two settings with different reach. **Allow creating new API keys** controls the whole organization, so it is the one to turn off for a company-wide freeze. **Allow creating new API keys in default workspace** is narrower: it controls only keys scoped to the default workspace, and turning it off wouldn't cover keys for your other workspaces. Anyone who finds **Create key** missing or disabled should ask an organization admin, who can change these settings.